The recommended server size for heavy dynamic workflow use in self-hosted Claude Managed Agents is 4 vCPUs and 8 GiB of memory. Dynamic workflows (beta) let an agent write a script that starts many agents, and the server runs that script in the background as a workflow run. The size is meant for deployments whose runs often get near 128 workflow agents at once, the ceiling with the default `scheduler.max_concurrent_turns`. It is a figure for each server, not a total for the deployment, and using the Files API adds 1 GiB.